# Design note: display, input, permissions and key storage in Claude Code 0.2.26 to 0.2.34

Three Claude Code versions dated April 2, 2025 changed how the tool looked, how it took input, and how it handled access. This note groups those changes by the concern that each one addressed.

**Reading code changes.** A diff shows what differs between two versions of a text. Version 0.2.26 added a word-level diff display, and the stated aim was improved code readability.

**Rendering colors.** Version 0.2.30 added an ANSI color theme, a theme based on ANSI terminal colors. Its purpose was better terminal compatibility, which made it the relevant option for someone whose terminal handled the existing colors poorly.

**Editing the prompt.** For people used to the keys of the Vim editor, version 0.2.34 supplied Vim bindings for text input. The bindings had to be enabled, and either of two commands did it:

```
/vim
```

```
/config
```

**Controlling tools.** Tool permissions determine which tools Claude may use. Version 0.2.26 gave them a dedicated command, `/approved-tools`, for managing those permissions from inside a session.

**Storing credentials.** Starting with version 0.2.30, API keys were stored in the macOS Keychain, the credential store built into macOS. This change was Mac-only, so it did not describe key storage on any other operating system.

Of these five changes, only the Keychain storage carried a platform restriction in the release notes. The color theme shipped in the same 0.2.30 release without one.